**Questions teams ask before adopting threshold compaction on Claude Platform**

*Is threshold compaction the only way to get a summary of older context?*
No. Two kinds of compaction are supported side by side. With threshold compaction, the API writes the summary by itself when input tokens reach a set threshold. With on-demand compaction, the developer picks the moment at which the summary is written.

*Is it generally available?*
Threshold compaction is in beta. Messages API requests use the beta header `compact-2026-01-12`, written as `betas=["compact-2026-01-12"]` in the Python SDK. The edit type that enables the feature is spelled differently, as `compact_20260112`.

*We call Claude through a cloud provider. Can we use it?*
The beta covers the Claude API, Amazon Bedrock (bedrock-runtime included), Claude Platform on AWS, Microsoft Foundry, and Claude Models on Google Cloud in both the Anthropic managed and Google managed forms.

*How does it relate to zero data retention (ZDR)?*
Threshold compaction is ZDR eligible, although restrictions apply to Covered Models. The results of server-side compaction come back in the API response and are round-tripped statelessly: the summary is returned to the client, which sends it back with later requests.

*Do Managed Agents sessions need the same setup?*
They do not. Compaction in Managed Agents is always on and compacts the session's conversation history so that it fits the context window. In the Messages API, by contrast, a request has to include the `compact_20260112` edit before threshold compaction runs.